A file has vanished from an Enterprise Frontier Safeguards (EFS) bucket, and the owner wants to know which role removed it. The question matters in a shared AWS account, where people who can create IAM roles or hold broad S3 and KMS rights can delete files, read transcripts, review files and metadata, and end Anthropic's access. One AWS feature logs every role-made delete with the role and its source identity, once it is turned on for the bucket. Files removed by lifecycle expiry leave no entry there. The feature is CloudTrail data events.